**Why older Python streaming code broke on 2024-05-30**

Streaming in the Anthropic Python SDK moved to iterating over events in version 0.27.0 (2024-05-30), for messages and for tools alike. Beta messages got their own streaming helpers on 2025-01-14 in version 0.43.0. Code written in the earlier style broke with version 0.28.0, also released on 2024-05-30, whose breaking change deleted the API that such code relied on: `event_handler`.